**Turning a brief into a project, and finding context in existing work**

A brief or a goal can be the starting point for a structured project, with an AI assistant creating the sections and tasks. The same assistant can look through tasks, projects, and notes to bring relevant context into a conversation. Both abilities are claimed by the Claude marketplace listing for the work management platform MeisterTask, and both depend on authorizing the MeisterTask MCP server, the connection between the user's workspace and the assistant.